A birdwatching app's Python backend drops the first item of `response.content` as "the reasoning" and shows whatever remains. Hard identification questions display fine. Simple ones, such as a greeting, sometimes leave users with an empty bubble.

The app calls Claude Opus 5.6 (`claude-opus-5-6`), which uses adaptive thinking: Claude determines when and how much to think. A Messages API response can put `thinking` blocks before `text` blocks, but Claude can skip thinking for a request that doesn't need it, and then no `thinking` block exists. The backend was discarding the answer. Selecting blocks by `type` handles both shapes:

```python
for block in response.content:
    match block.type:
        case "thinking":
            print(f"\nThinking summary: {block.thinking}")
        case "text":
            print(f"\nResponse: {block.text}")
```

On Claude Opus 5.6, `block.thinking` is empty unless the request sets `display: "summarized"` in the `thinking` parameter.